A grant-proposal drafting tool crashes with an attribute error while showing live text. Its Python loop reads `event.id` on every event and saves whatever comes back without checking it.

The preview events in Claude Managed Agents (beta), `event_start` and `event_delta`, have no `id` of their own. The start carries the upcoming message's ID in `event.event.id`, and a delta carries it in `event.event_id`. With the Python SDK helper `accumulate_managed_agents_event`, pass `None` on the start, pass the stored snapshot on each delta, and keep the result only when it is not `None`:

```python
match event.type:
    case "event_start":
        snapshot = accumulate_managed_agents_event(None, event)
        if snapshot is not None:
            previews[event.event.id] = snapshot
    case "event_delta":
        preview = accumulate_managed_agents_event(
            previews.get(event.event_id), event
        )
        if preview is not None:
            previews[event.event_id] = preview
            text = "".join(block.text for block in preview.content)
```

Here `previews` is the developer's dictionary keyed by event ID, and `text` is the running preview.